One way to check the result of a memory import into Claude is to ask in a fresh chat, "I updated my memory. What did you learn about me?" You don't have to type it yourself. Once the import finishes, your updated memory shows up shortly afterward, and a button labeled "See what Claude learned about you" opens a new conversation with that prompt.